**Decision Guide: Does a Rhizome AI Question Need an Enterprise Account?**

The Claude Marketplace listing for the Rhizome AI regulatory research plugin describes its coverage in two parts. One part is its general datasets. The other is 50+ more databases, all translated to English, that Enterprise accounts can also search. These checks show where a question falls.

**Is the authority the UK MHRA, Health Canada, Swissmedic, TGA or Germany's BfArM/PEI?** The general datasets include approvals, assessment reports, guidance, regulations and clinical trials from these authorities. Health Canada's clinical study reports (PRCI) are listed separately, among the Enterprise databases.

**Is the question about an international standard or US market access?** Both are in the general datasets. The standards come from ICH, IMDRF, PIC/S, ISO and GHWP. The US market access data consists of CMS coverage decisions, HCPCS codes and Part B drug pricing.

**Does it involve FDA adverse events?** FAERS and MAUDE, the two FDA adverse event databases, are in the Enterprise set.

**Does it concern Japan, China, South Korea, Brazil or Taiwan?** Japan's PMDA, China's NMPA/CDE, South Korea's MFDS, Brazil's ANVISA and Taiwan's TFDA/CDE are all Enterprise databases.

**Is it another national authority?** The Enterprise set also takes in Argentina ANMAT, India CDSCO, South Africa SAHPRA, Saudi SFDA, Türkiye TİTCK, Israel MoH and UAE EDE.